Transcripts sometimes show almost no trace of what a prompt line asks for, once the prompt's own mentions of the marker have been subtracted from the tally. In a Claude app, that near-zero figure signals that the model is paying the line no attention. Cutting the line will not lower the bill, since cached text that triggers nothing costs very little to begin with. Such text is called dead weight.